**Briefing: data protection and responsible use in Claude for Teachers**

Claude for Teachers is Anthropic's free offering for US K-12 educators and districts. Anthropic describes its student data protections in three parts and pairs them with training material for teachers.

**Model training.** For every verified educator account, training is off by default. Anthropic summarizes this to teachers as "Your conversations stay yours."

**Terms.** Under the heading "Built with FERPA in mind," Anthropic distinguishes two account types. Educator accounts include FERPA-aligned terms. District accounts include school- or district-wide K-12 terms together with a data privacy agreement.

**The AFT Gold Standard.** AFT stands for the American Federation of Teachers. Anthropic says that Claude for Teachers is informed by the AFT Gold Standard and built to the privacy standard that the federation set for student data protection. A quotation that Anthropic publishes with the product explains the standard this way: "We've been working with Anthropic on a Gold Standard that sets out industry best practices for safety and privacy in K-12 education."

**AI fluency resources.** The American Federation of Teachers has a second role, as co-creator of a train-the-trainer module in Anthropic's AI fluency resources for pK-12 teachers. The same resources include AI Fluency courses co-created with Teach For America. The material is model-agnostic, meaning that it is not tied to one AI model. It covers which classroom tasks AI is suited for and how to use it responsibly with students in mind.